**`tool_choice` in Claude's OpenAI SDK compatibility layer**

The `tool_choice` field can force a tool call, either with the value `"required"` or by naming a function. In the Claude API's OpenAI SDK compatibility layer, which lets official OpenAI SDKs call Claude, those forcing values return a 400 error on some models. The restriction is model-dependent and does not apply to every Claude model. Where it does apply, set `tool_choice` to `"auto"` instead.